**Q: Am I right that a Cowork plugin's MCP config can pull values from environment variables instead of having them typed in?**

Yes. According to the create-cowork-plugin skill in Anthropic's knowledge-work-plugins repository, all MCP configs support `${VAR_NAME}` substitution. Two kinds of value are available. `${CLAUDE_PLUGIN_ROOT}` expands to the plugin directory, and the skill says to always use it for portability. `${ANY_ENV_VAR}` stands for any of the user's environment variables, as with `${API_KEY}` in the skill's stdio example below. The skill also says to document all required environment variables in the plugin README.

```json
{
  "mcpServers": {
    "my-server": {
      "command": "node",
      "args": ["${CLAUDE_PLUGIN_ROOT}/servers/server.js"],
      "env": {
        "API_KEY": "${API_KEY}"
      }
    }
  }
}
```